A platform engineer at a freight company ships a code-review agent to every developer through managed policy. She wants to know whether a plugin that a developer installs could reword or swallow that agent's report.

Claude Code's sec-default mod, a built-in plugin seated outermost for organizations, prevents this. A person's plugins sit in the `user` tier, beneath the organization's `prepend` tier and above its `append` tier. At `tool.describe`, `command.describe`, `agent.offer`, `agent.spawn` and `agent.report`, the mod reads the subject's pinned `e.provider.tier`. When it is `prepend` or `append` (a policy-installed plugin, the managed folder, a policy MCP server), the event continues past the user tier:

```ts
next.to(e, "append")
```

A subject provided by `user`, `builtin` or `core` passes with `next(e)`. A person's plugin therefore neither rewrites nor consumes the report of an organization's agent, or of a fork of the organization's skill or command.